**Q: Do I need to author a skill myself before Claude can work on Word and PowerPoint files?**

Not for those formats. Anthropic provides pre-built Agent Skills for PowerPoint, Excel, Word and PDF files. Writing your own is for needs beyond those: such skills are called Custom Skills, and you upload them to your workspace.

An Agent Skill on Claude Platform is a reusable package of instructions, metadata and optional scripts. Claude uses a skill automatically when it is relevant to the task. A team could therefore rely on the pre-built skills for its Word and PowerPoint files and add a Custom Skill describing, say, how it writes release announcements.